An integration engineer is feeding records from a FHIR server into a review screen for a nursing team. The nurses want the latest items at the top, and he would rather have the server order them than rearrange everything in his own code.

The search modifier for this is `_sort`. According to the pagination reference of the fhir-developer skill in Anthropic's Claude for Healthcare plugin, `_sort` sorts results by field, and a `-` prefix on a field name sorts it in descending order. The reference's example names two fields separated by a comma:

```
_sort=-date,name
```

Here `date` carries the `-` prefix and is sorted descending, while `name` has no prefix. The engineer adds the modifier to his search URL alongside his other query parameters.